Two automated jobs are planned for a farm-equipment rental chatbot: one updates the agent, the other creates workspaces and deploy identities. The team wonders whether both can sign in alike without a person present.

For pipelines on the Claude API, the beta `anthropics/anthropic` Terraform provider uses Workload Identity Federation, in which a job presents an identity token and gets an access token. The profile is selected with `ANTHROPIC_PROFILE`, and the scope follows the resources:

- The agent job manages Claude Managed Agents resources, which need a credential acting in one workspace, so it uses a federation profile with the `workspace:developer` scope.
- The other job manages organization resources, so it uses a federation rule with the `org:admin` scope. That rule targets a service account whose `organization_role` is `admin`.

Only the Claude Console can create the `org:admin` rule, so someone sets it up there before the organization job first runs.